**`$.http.fetch` call limits**

`$.http.fetch` is the mods API method in Claude Code for HTTP requests from a mod. One call may take 30 seconds, and that time includes redirects and the body. It follows at most 5 redirects. The request body is limited to 4 MiB, counted in characters, and a call with a larger body rejects.